**Q: Can my Go program ask the API about models instead of relying on a list I maintain by hand?**

Yes, through `client.Models` in the Anthropic Go SDK, which has two methods.

`client.Models.List` sends GET /v1/models. It takes an `anthropic.ModelListParams` and returns `(*pagination.Page[anthropic.ModelInfo], error)`, a page of model records.

`client.Models.Get` looks up one model. It sends GET /v1/models/{model_id}, takes the model ID as a string plus an `anthropic.ModelGetParams`, and returns `(*anthropic.ModelInfo, error)`.

Both methods describe a model with the `anthropic.ModelInfo` type, and both take a `context.Context` first.

```go
// params is an anthropic.ModelListParams
page, err := client.Models.List(ctx, params)

// query is an anthropic.ModelGetParams
info, err := client.Models.Get(ctx, modelID, query)
```